Testing AI agents at scale and catching issues before customers see them was something Sendbird's AI/ML team couldn't really do in the past, according to its software engineer Clara Park. That changed for Delight.ai's support agents, and Anthropic's case study states that each customer deployment now goes through regression testing in the team's own internal tooling. Park said that essentially the whole workflow for debugging and regression testing was built on Claude Code.